Auto mode, one of Claude Code's permission modes, became the starting mode for more sessions in version 2.1.283. That release changed interactive sessions on third-party providers, and interactive sessions with telemetry off, to start in auto mode when no permission mode is configured. The `permissions.defaultMode` setting still overrides this starting mode.